Kofi has been asked to write down how his nonprofit should sound so that new staff stop guessing. He is staring at a blank page and does not know which headings such a document needs.

The Brand Voice Documentation Framework inside the `brand-review` skill, in Anthropic's Marketing plugin, supplies them. The framework is used to evaluate content against brand standards or to help a user document a brand voice, and it says a complete document covers seven areas:

1. Brand Personality, the brand defined as if it were a person
2. Voice Attributes
3. Audience Awareness
4. Core Messaging Pillars
5. Tone Spectrum
6. Style Rules, meaning specific grammar, formatting and language rules
7. Terminology, meaning preferred and avoided terms

Kofi can take these seven as his outline and fill in each one.